**Q: What does upgrading to `code_execution_20260521` actually buy me? I don't want to change a version string for nothing.**

A: It told Claude about the clock. The Claude API's code execution tool has a 90-second execution time limit per cell, and `code_execution_20260521` disclosed that limit in the tool description. The purpose was to let Claude budget long-running cells against the time available.

What was announced for this version was the disclosure of the 90-second limit, so the upgrade is most relevant if your workloads include cells that run for a long time. The code execution tool began supporting this version on June 11, 2026, and no beta header was required.